There is no switch to flip before the Compliance API starts reporting how uploaded files were classified in Microsoft Purview. Whether an organization sees the data depends on the organization instead. It must be a Claude Enterprise organization, and some of those are left out, including ones with zero data retention and ones on a HIPAA-ready Enterprise plan. The feature in question is Microsoft Purview sensitivity labels (MIP labels), and it is in beta.